ZDR, short for zero data retention, is not available for Claude Managed Agents (beta) or for its vaults, which store per-user credentials. One exception exists: self-hosted Managed Agents under Legacy ZDR. Managed Agents sessions are stateful resources, and a session's transcript persists until you delete it.